**Workshop lab sheet: your first hour with the Claude for commerce plugin**

*Goal.* Finish with a scaffolded agent, using Claude Code and Claude for commerce, the open-source blueprint for a customer-facing shopping agent and a store-facing merchant agent. The blueprint is reference code to fork and adapt, not a hosted service.

**Exercise 1: get the code.**

```bash
git clone https://github.com/anthropics/commerce-agents
```

Follow the repository's setup instructions and run both agents locally before generating anything.

**Exercise 2: install the plugin.** The Claude Code plugin is shipped as part of the blueprint, and the README in the repository tells you how to install it. Keep your clone, because the plugin reads it as the reference when it builds an agent against your systems.

**Exercise 3: scaffold.** Enter `/scaffold-commerce-agent`. Expect an interview about your stack, followed by a playback of the plan. Compare that plan with your answers. The command then scaffolds a shopping agent, a merchant agent, or the pair, built on the reference packages.

**Exercise 4: meet the skills.** Besides its commands, the plugin holds six skills, and each one loads whenever the Claude Code conversation matches it. Their subjects are:

- the architecture
- prompt caching
- UI as tools
- trust and safety
- evals
- merchant operations

Pick one subject, such as prompt caching, and discuss it with Claude Code in the context of your new agent.

*Discussion.* Which of your interview answers shaped the plan most, and would your store need one agent or both?